# Test plan for a Security posture collector

The component under test reads Security posture activities from the Claude Compliance API Activity Feed and stores them for a security information and event management (SIEM) system. It implements this loop:

```text
query = activity_types[]=org_security_control_attestation_updated
      & created_at.gte={now - 4 hours}
      & order=asc
      & limit=5000
cursor = null
loop:
  if cursor is null:
    page = GET /v1/compliance/activities?{query}
  else:
    page = GET /v1/compliance/activities?{query}&after_id={cursor}
  for activity in page.data:
    if activity.id is not in stored_ids:
      store(activity)
      add activity.id to stored_ids
  if not page.has_more: break
  cursor = page.last_id
```

Run each case against a stubbed feed.

| Case | Stub behavior | Expected result |
|---|---|---|
| First page | Any response | The request has no `after_id` |
| Two pages | Page one has `has_more` true | The second request sends page one's `last_id` as `after_id` |
| Last page | `has_more` is false | The loop stops |
| Clock moves | Time advances between pages | `created_at.gte`, the filters and `order` match on both requests |
| Known ID | An `id` is in `stored_ids` | The activity is not stored again |
| Late activity | A new activity appears with a `created_at` two hours old | The next run stores it |
| Persistent failure | A request fails after the error-handling retries | The run ends, and the next run starts with a null cursor |

The late-activity case reflects real behavior: any of these activities can become queryable after the feed's usual 1-minute indexing lag, and a collector that only moves forward never sees it. The clock case also checks that the timestamp is in UTC and URL-encoded. An outage beyond 4 hours belongs to a separate test, because the daily 15-day re-read is the job that recovers those activities.